The day after IT limited which plugin catalogs Claude Code may use, a technical writer named Bea noticed that plugins she kept in `~/.claude/skills/` had stopped loading. So had the ones in her project's `.claude/skills/` folder.

Plugins loaded from those two directories are called `@skills-dir` plugins. Any `strictKnownMarketplaces` allowlist, even an empty one, stops Claude Code loading them from both locations. The key is managed-only, so Bea needs her administrator to make the change. The administrator adds a `skills-dir` entry, which has no other fields, and leaves `strictPluginOnlyCustomization` unset:

```json
{
  "strictKnownMarketplaces": [
    { "source": "github", "repo": "acme-corp/approved-plugins" },
    { "source": "skills-dir" }
  ]
}
```

The `{ "source": "skills-dir" }` entry has meaning in only two keys. In `strictKnownMarketplaces` it keeps these plugins loading, and in `blockedMarketplaces` it blocks them.